The `-j` flag of Promptfoo's `eval` command sets the concurrency of the requests made during an evaluation. According to the classification evaluation README in Anthropic's claude-cookbooks repository, the default concurrency is 4. To increase it, the README gives an example that raises the value to 25, run from the `evaluation` directory:

```
npx promptfoo@latest eval -j 25
```